A migration task landed on May 28, 2026 for anyone paying premium pricing to get faster output from Claude Opus 4.6. They were told to move to the equivalent feature on Claude Opus 4.7 or on Claude Opus 4.8, and the window was short, since removal was announced for approximately 30 days after launch. What Anthropic deprecated that day was fast mode for Claude Opus 4.6.